`mcp.client.streamable_http` is the Python module that `streamable_http_client` is imported from when you wrap a Model Context Protocol (MCP) server as custom tools for Claude Managed Agents (beta). The function has carried that name since `mcp` 1.24, which renamed it from `streamablehttp_client`, so 1.24 is the lowest version that works with this import. Install it together with the Anthropic SDK's `mcp` extra:

```bash
pip install "anthropic[mcp]" "mcp>=1.24"
```

```python
from mcp.client.streamable_http import streamable_http_client
```